A freight company's dispatch assistant runs on Claude Sonnet 5.5. The team lead has asked its developer for a summary of how the next Sonnet differs, and he had planned to work it out by comparing replies from both models by hand.

Claude Platform already documents that comparison. The page "What's new in Claude Sonnet 5.6" describes changes from Claude Sonnet 5.5, which is exactly his starting model:

```text
https://platform.claude.com/docs/en/models/sonnet-5-6/whats-new-sonnet-5-6
```

He can pair it with the Claude Sonnet 5.6 migration guide, which names the biggest changes for Messages API code coming from Claude Sonnet 5.5. On Claude Sonnet 5.6, thinking can't be disabled, and edits to earlier conversation turns return errors by default. The default effort level drops from `high` to `medium`, while the price per token is the same.